**Updating a tool without touching the `tools` array**

Changing a tool's name, description or parameters in the original `tools` array invalidates a Claude conversation's entire prompt cache. To avoid that edit, a developer can leave the array alone and send the new or revised definition later, in a `tool_addition` block within a mid-conversation system message. This route is in beta, is limited to supported models and to platforms that accept it, and may still miss the cache under some circumstances. The header that the request must carry for it is `inline-tools-2026-09-15`.